**`mcpdo` and the secret store fallback**

`mcpdo` is the experimental connection client installed as a second bin by the MCP Inspector package. When it needs a fallback secret store, the place where credentials are kept, it never lands on `memory`. Its commands run as processes separate from its daemon, so it uses the file store instead. This differs from the web, CLI and TUI clients, which fall back to `memory` in a container whose secrets directory is not on a mounted volume.